Two colleagues at a robotics company hit the same wall in private chats with Claude. Owen, a technical writer, can read the firmware repository on the company's self-hosted GitHub but can't push to it. Sana can push to a new tooling repository, which the company's app installation doesn't cover. Claude added neither repository.

Claude Tag checks two things before it adds a repository from a registered GitHub Enterprise Server host to a one-to-one direct message session, and both must be true:

* The sender's GitHub Enterprise account has push access to the repository.
* The organization's GitHub App installation on the instance includes the repository.

Owen fails the first check and needs push access. Sana fails the second, so the tooling repository has to be included in the app's installation on the instance.